**Q: As a sysadmin, I'd rather drop Anthropic's crawler IPs at the firewall than edit robots.txt. Same result?**

No, and the firewall approach can work against you. Opting out of crawling by Anthropic's bots (ClaudeBot, Claude-User and Claude-SearchBot) requires modifying your robots.txt file. Blocking the IP addresses the bots operate from impedes Anthropic's ability to read that file. For that reason, alternate methods such as IP blocking may not work correctly and may not persistently guarantee an opt-out.

Put the rule in the robots.txt file in your top-level directory, and repeat it on every subdomain you want excluded. This example blocks ClaudeBot from the whole site:

```
User-agent: ClaudeBot
Disallow: /
```